**Q: I'm new to the Arfiti plugin for Claude. Is there one general skill for everyday bookkeeping, or only narrow single-job ones?**

There is a broad one, called arfiti-erp. According to the plugin's listing in the Claude marketplace, it operates the Arfiti ERP (enterprise resource planning system) through Arfiti's MCP connector, the link between Claude and the finance system. With it, Claude posts transactions and manages customers, vendors and employees. Its scope also reaches banking, payroll, expenses, fixed assets, budgets, projects, tax and period close. The plugin's other skills, such as arfiti-account-choice and arfiti-bill-processing, are each described around a single task, like choosing the account for one purchase or processing one vendor bill.